**Q: Custom tool call in Claude Managed Agents: who runs the database query?**

Your application does. In the Claude Cookbook's MongoDB Atlas example for Claude Managed Agents, every tool is declared as `type: "custom"`, and a call follows a three-step round-trip:

1. The agent calls the tool and the session pauses.
2. The host application, here a Python notebook, runs the matching handler with `pymongo`.
3. The host sends the JSON result back to the session.

The agent never touches the database or the connection string. The handlers run in the host process, never in the sandbox, and they wrap the example's MongoDB retrieval pipelines along with the payment-mandate check behind the `verify_mandates` tool.